The `organization_id` dimension of Claude's Usage and Cost Analytics API (beta) is reserved for a parent organization's key. Any other caller that groups by it, or uses its filter, receives an error. The filter is called `organization_ids`, and its spelling changes by language:

- curl: `organization_ids[]`
- Java: `organizationIds`
- PHP: `organizationIDs`
- C#: `OrganizationIds`
- Go: `OrganizationIDs`